`ant beta:agents create` is the command in `ant`, Anthropic's CLI for the Claude API, that provisions a single Managed Agent without going through `ant apply`. It reads the agent's definition as a YAML body on stdin, for example through a heredoc opened with `<<'YAML'`. Its counterpart for later changes is `ant beta:agents update`, which takes the agent's ID and a version. With these commands the developer keeps track of the resource IDs personally.

```sh
ant beta:agents create <<'YAML'
# agent definition goes here
YAML

ant beta:agents update --agent-id ... --version N
```